Initialization, camera and microphone access, and interface customization are the three subjects that come up commonly on forums about the Zoom Meeting SDK on iOS. Developers ask how the SDK is initialized, which permissions or entitlements the camera and mic need, and how a customized UI compares with the default one. This list of three comes from the "Meeting SDK (iOS) Pointers" page in the meeting-sdk skill of the partner-built Zoom plugin, published in Anthropic's knowledge-work-plugins repository.